One capability gained by migrating from Claude Haiku 4.5 to Claude Haiku 5.5 concerns the web: the newer model supports a tool built for tasks inside webpages, and the older model has no support for it. A developer choosing between these two Haiku models for webpage work should take that gap into account. On Claude Platform the feature is the browser use tool, declared as `browser_toolset_20260801`.